**Q: I have a design for a new MCP transport feature. I assume step one is writing up the full solution and sending it in?**

Step one is the problem, not the solution. The Model Context Protocol (MCP) Transports Working Group uses a problem-first workflow, in which work opens with a core problem statement created in its GitHub repository, `modelcontextprotocol/transports-wg`. That statement exists to get the group aligned on what the problem is and which requirements apply to it. Defining a solution comes next, and it is done together with other interested participants. So write down the problem that your design addresses and its requirements, and create that statement in the repository first.